# How to Subscribe to Zoom Meeting and Webinar Events in the Marketplace Portal

This procedure follows the webhook subscriptions reference in the Zoom plugin, a partner-built plugin in Anthropic's knowledge-work-plugins repository. A subscription makes Zoom send event notifications to your server.

## Before you start

Prepare the two settings that the plugin's reference marks as required. One is the endpoint, called `notification_endpoint_url`, which must use HTTPS and be publicly accessible. The other is the list of event types you want, called `events`.

## Steps

1. Open your app in the Zoom Marketplace at marketplace.zoom.us.
2. Go to **Feature** → **Event Subscriptions**.
3. Enter a subscription name and the endpoint URL.
4. Select the events to subscribe to.
5. Save and activate the subscription.

## Choosing events in step 4

For meetings, the plugin's reference lists nine events. `meeting.created` fires when a meeting is scheduled, `meeting.updated` when its settings change and `meeting.deleted` when it is deleted. `meeting.started` and `meeting.ended` mark its beginning and end. Attendance changes arrive as `meeting.participant_joined` and `meeting.participant_left`, while `meeting.sharing_started` and `meeting.sharing_ended` report a screen share beginning and ending.

For webinars, the list has four entries. `webinar.created` signals that a webinar was scheduled, `webinar.started` that it began, `webinar.ended` that it finished, and `webinar.registration_created` that a new registration came in.

An app that follows who comes and goes during meetings would select the two participant events. An app that counts webinar sign-ups would select `webinar.registration_created`.